A release pipeline at a travel company publishes a booking-helper plugin, and then a person decides by hand who gets it. That last step can be scripted through the Plugins API for Claude Enterprise organizations. `POST /v1/organizations/plugins/{plugin_id}/installation_settings/{target}` sets the installation setting of an organization-owned plugin for one target, either `organization` or a group's `rbac_group_` ID. It creates the setting or changes the existing value, then returns the setting. The scope is `write:plugins`.

The body has a single field, `installation_preference`, and it is required. The allowed values are `required`, `auto_install`, `available`, and `not_available`:

```json
{ "installation_preference": "auto_install" }
```

One call covers both creation and update, so the pipeline needs no existence check. Setting the value the target already holds changes nothing, which lets a rerun send the same request again.